**Briefing: three Zoom endpoint groups listed only with `:admin` scopes**

This briefing draws on the granular OAuth scopes reference in the Zoom plugin for Claude (`partner-built/zoom-plugin` in Anthropic's knowledge-work-plugins repository). The reference maps Zoom API endpoints to scope strings. Many endpoints have both an unsuffixed scope and one ending in `:admin`, but the three groups below have only the `:admin` form.

**Team Chat Legal Hold.** All six endpoints are `:admin` only. Four act on legal hold matters and two act on a matter's files.

- Adding a matter uses `team_chat:write:legal_hold_matter:admin`.
- Updating a matter uses `team_chat:update:legal_hold_matter:admin`.
- Deleting matters uses `team_chat:delete:legal_hold_matter:admin`.
- Listing matters uses `team_chat:read:list_legal_hold_matters:admin`.
- Listing the files of a given matter uses `team_chat:read:list_legal_hold_matter_files:admin`.
- Downloading those files uses `team_chat:read:legal_hold_matter_file:admin`.

**Team Chat Reports.** Both scopes start with `report:` rather than `team_chat:`.

- "Get chat sessions reports" is paired with `report:read:list_chat_sessions:admin`.
- "Get chat message reports" is paired with `report:read:chat_session:admin`.

**Whiteboard Collaborator.** Four endpoints manage a whiteboard's collaborators.

- Sharing a whiteboard to new users or team chat channels uses `whiteboard:write:collaborator:admin`.
- Updating collaborators uses `whiteboard:update:collaborator:admin`.
- Getting the collaborators uses `whiteboard:read:list_collaborators:admin`.
- Removing a collaborator uses `whiteboard:delete:collaborator:admin`.

Across these twelve endpoints, the reference shows no unsuffixed scope and no `:master` scope.